# Comparing Claude Code disable variables with their neighboring controls

Some Claude Code environment variables overlap with a setting or with a broader variable. The pairs below show which control wins or which one fits better. Each disable variable takes the value `1`.

### File checkpointing
`CLAUDE_CODE_DISABLE_FILE_CHECKPOINTING` and the `fileCheckpointingEnabled` setting control the same feature, and the variable overrides the setting. With checkpointing disabled, `/rewind` has no way to restore code changes.

### Git instructions
When `CLAUDE_CODE_DISABLE_GIT_INSTRUCTIONS` is set, it takes precedence over the `includeGitInstructions` setting. Claude's context then loses both the built-in commit and PR workflow instructions and the git status snapshot. This is useful if your own skills define the git workflow.

### Session quality surveys
The "How is Claude doing?" surveys have an off switch and a dial. `CLAUDE_CODE_DISABLE_FEEDBACK_SURVEY` disables them outright, whereas the `feedbackSurveyRate` setting chooses a sample rate. Three other variables disable the surveys as well: `DISABLE_TELEMETRY`, `DO_NOT_TRACK` and `CLAUDE_CODE_DISABLE_NONESSENTIAL_TRAFFIC`. When one of those is set, `CLAUDE_CODE_ENABLE_FEEDBACK_SURVEY_FOR_OTEL` can opt back in.

### Built-in subagents
Scope separates this pair. `CLAUDE_CODE_DISABLE_EXPLORE_PLAN_AGENTS`, which needs Claude Code v2.1.198 or later, turns off the built-in Explore and Plan subagents. Exploration then falls to Claude's search tools or the general-purpose subagent. For removing every built-in subagent type in the Agent SDK or in non-interactive mode, `CLAUDE_AGENT_SDK_DISABLE_BUILTIN_AGENTS` is the one to use instead.

As an example, a user whose settings enable `includeGitInstructions` can still drop that guidance for one terminal session on macOS, Linux or WSL:

```bash
export CLAUDE_CODE_DISABLE_GIT_INSTRUCTIONS=1
claude
```